Quality gates for an agent team in Claude Code, such as demanding passing lint checks or verifying that output files are present, belong at the moment just before a teammate stops working. The hook event for that moment is `TeammateIdle`, which runs once a teammate completes its turn and is on the point of going idle. You cannot narrow it with a matcher: hooks on this event fire on every occurrence.